**`initializeTimeoutMs` and slow hooks in `startup()`**

`initializeTimeoutMs` caps how long the TypeScript Agent SDK's `startup()` waits for the Claude Code subprocess to initialize, and whether it is set matters for slow SessionStart and Setup command hooks. Left unset, time spent in those hooks doesn't count toward the 60-second default, up to 10 minutes in total, so initialization can take 11 minutes at most. Set to any value, including `60000`, it is the limit even while a hook is running. The extra time requires SDK v0.3.304 or later.

```typescript
import { startup } from "@anthropic-ai/claude-agent-sdk";

const lenient = await startup();                              // hooks get extra time
const strict = await startup({ initializeTimeoutMs: 60000 }); // firm 60-second limit
```